"Newer means pricier" is the assumption that keeps a structural-engineering homework checker on Claude Opus 4.5. The developer finally looks up the numbers before the next school term.

Among these Claude Opus models, the two newest are the cheaper group. Prices are USD per million tokens (MTok), and the cache rates apply to writing a prompt prefix to the prompt cache or reading it back.

| Rate | Claude Opus 5.6, 5.5 | Claude Opus 5, 4.8, 4.7, 4.6, 4.5 |
| :-- | :-- | :-- |
| Base input | $4 | $5 |
| Output | $20 | $25 |
| 5-minute cache write | $5 | $6.25 |
| 1-hour cache write | $8 | $10 |
| Cache hits and refreshes | $0.20 | $0.50 |

Rates alone don't settle the bill for this move. Claude 4.7 and later models use a newer tokenizer that produces approximately 30% more tokens for the same text, so the developer should recount real prompts before comparing totals.